**Reference topology of the Zoom plugin's distributed meeting architecture**

The reference topology in the partner-built Zoom plugin's distributed meeting file (anthropics/knowledge-work-plugins) has three groups of components. An API Gateway leads to the Meeting Command Service; Webhook Ingress verifies, queues and projects events into stored state; Recovery Services handle retries, reconciliation by REST pull and dead letters.

```text
API Gateway
  -> Meeting Command Service
      -> Idempotency Store (Redis/Postgres)
      -> Token Broker
      -> Zoom REST API
      -> Outbox/Event Bus

Webhook Ingress
  -> Signature Verify + URL Validation
  -> Queue (Kafka/SQS/Rabbit)
  -> Projection Workers
  -> Meeting State Store

Recovery Services
  -> Retry Worker
  -> Reconciliation Poller (REST pull)
  -> Dead Letter Reprocessor
```